Which prompt produces shorter horoscopes? An entertainment site is comparing two wordings, and its PHP script estimates the length of each streamed Claude reply by counting words. The editor wants real token figures and also wants to know why each reply stopped.

Both are available once the stream has been fed to `MessageAccumulator` from the Anthropic PHP SDK, which assembles events into one complete message with usage and the stop reason included:

```php
use Anthropic\Lib\Streaming\MessageAccumulator;

$accumulator = MessageAccumulator::forMessages();
foreach ($stream as $event) {
    $accumulator->accumulate($event);
}
if (!$accumulator->isComplete()) {
    throw new RuntimeException('The stream ended early');
}
$message = $accumulator->message();
echo $message->usage->outputTokens, "\n";
```

`$message->usage->outputTokens` is the output token count, spelled in camelCase. The stop reason is part of the same `$message`, so the script can log both per prompt.